The state machine Olena wrote for her data-pipeline agent assumes that a waiting session stays put until her service answers every pending request. In testing, a session went back to work with two requests still unanswered, and her code flagged an impossible transition.

Her session uses the Managed Agents beta of the Claude API with `async_tools` enabled, and that setting allows this. A `session.status_idle` event whose `stop_reason.type` is `requires_action` lists in `event_ids` the blocking events, such as tool confirmations or custom tool results. With `async_tools` enabled, the session can return to running after only some of them are resolved, after an accepted `user.message`, or with no input from the client at all. The next idle event can then list other ids.

Olena should accept a `session.status_running` event in these cases, read `event_ids` afresh from each idle event, and execute each call only once, since ids can repeat.